**In my Claude Code mod I returned `{ value: { spinnerTipsEnabled: false } }` from `settings.read`, assuming it gets merged in like a patch. I also want to change `env`. Will this work?**

It isn't a patch. When Claude Code reads settings (the hook runs on those reads in v2.1.304 or later), a key you omit from `value` is unset. Build your result from the `value` that `next(e)` resolves to, as in `{ value: { ...read.value, spinnerTipsEnabled: false } }` where `read` is `await next(e)`.

For each key you change, your value replaces the key's whole value in the session's merged settings, provided it fits the key's schema.

Changing `env` won't work. Claude Code reads some keys, such as `env`, from each source separately, and changing them has no effect.